**Deciding how to change a Claude Platform rate limit**

Rate limits exist at two levels. The organization has its limits, and each workspace either inherits them or stores an override. The right route depends on which level has to move.

**The organization needs more capacity.** Request higher limits. The Rate Limits API reads organization-level values but has no way to modify them.

**One workspace needs a manual adjustment.** No code is required. Open the Rate limits page in the Claude Console, pick the workspace in the **Workspace** dropdown menu, then click **Edit** beside the model.

**Provisioning automation manages the workspace.** Call the Rate Limits API's Set Workspace Rate Limits endpoint, which sets or clears overrides for a single rate limit group per request and needs Admin API credentials. Expect up to about an hour before the change is live. Setting workspace rate limits is unavailable on Claude Platform on AWS.

**You are considering a large override to escape an organization limit.** It won't help. Suppose the organization allows 4,000 requests per minute and you set the workspace's `requests_per_minute` to 6,000. The API keeps 6,000 as the stored `value`, returns 4,000 in `org_limit`, and enforces 4,000, since the lower figure always applies.

**You want to know whether an override exists first.** List the workspace's limits. The default response contains overrides only, so an absent group is inheriting the organization's limit. Add `include_inherited=true`, or read the organization endpoint, to view those inherited numbers. With that parameter on, only two things explain an absent group: it doesn't apply to the workspace, or the organization has no limit for it.